Signs of customer mood shift earlier than revenue, which is why a growth report can include them. Such signs include chargebacks and disputes in PayPal and Stripe, with their counts and reasons; complaints, refund asks and cancellation requests arriving in Gmail or Microsoft 365; recent public reviews on Google, Yelp and industry sites, found by web research; and HubSpot ticket volume and themes where the CRM handles support. Anthropic's growth-pulse skill, in the Small Business plugin, groups these as sentiment and calls it the pulse's leading indicator.